**A streamed reply that always cuts off at 30 seconds**

If streamed Claude API responses in a Java application stop at the 30-second mark whenever they run long, check how the time limit was configured. The Anthropic Java SDK ends any stream that outlasts the duration set for the whole request. The likely cause is therefore a `timeout` given as `Duration.ofSeconds(30)`, and the duration has to be long enough to cover the entire stream.